`--since=15m` on Helm and `--since 15m` on Docker Compose pull the last 15 minutes of logs for locating a failed request in a Claude Enterprise MCP tunnel. Read both the tunnel client and the proxy. On Helm, replacing `mcp-tunnel` if your install has another name:

```bash
kubectl -n mcp-tunnel logs -l app.kubernetes.io/component=gateway -c tunnel-client --prefix --tail=-1 --since=15m
kubectl -n mcp-tunnel logs -l app.kubernetes.io/component=gateway -c mcp-proxy --prefix --tail=-1 --since=15m
```

On Docker Compose, in the deployment directory:

```bash
docker compose logs --since 15m tunnel-client
docker compose logs --since 15m mcp-proxy
```